**A teammate rotated our MCP tunnel token in the Console this morning and meant to update the cluster after lunch. Then a node drained and the tunnel pod never reconnected. Why?**

Clicking **Rotate token** on the tunnel's detail page invalidates the current token at once. From that moment until the `mcp-tunnel-token` Secret holds the new value and the rollout completes, any pod that restarts with the old token cannot reconnect. A node drain triggers such a restart, and so does an eviction or an OOM.

With manual credentials, update the Secret promptly after rotating. If your availability requirements are stricter, use programmatic access (the setup component authenticating through Workload Identity Federation), where Anthropic's Helm chart handles the rotation atomically. MCP tunnels on Claude Platform are in research preview.